A third-party (3P) deployment of Claude Desktop with a mix of Windows, macOS and Linux computers can give each platform its own status line program since v4.16336.0, released on 2026-11-03. Timing matters for the rollout. Devices still on an earlier version refuse the entire `sessionStatusLine` setting once the new key is in it, and their status line disappears. Wait until every device has updated, and then add `platformOverrides` to `sessionStatusLine`.